Before February 16, 2027, Code sessions in Claude Desktop on an LLM gateway may already ask users to approve Auto mode actions that need a review, or refuse them. Typical triggers are **Server-side Auto mode checks** being turned off, a review result that never arrives, and a refused review request. The explanation can be that Anthropic ended Claude Code's built-in safety check early for the organization's Code sessions, which it can do when the gateway forwards requests to the Claude API.